Lucia has been asked for a view of the logistics sector by the end of the week. Her raw material is scattered across earnings calls, regulatory filings and several research reports, and her notes don't yet add up to a picture. Market research is one of the common uses of Claude for Financial Services. Claude compiles sector trends, competitive analysis and company comparisons using data from integrated sources, meaning the financial data providers linked through integrations called Connectors (Daloopa and Morningstar). It also helps synthesize information from earnings calls, SEC filings and research reports into a comprehensive market view. Lucia can ask Claude to compare the main logistics companies and draw her calls, filings and reports together into one sector overview.